**Why an MCP tools change shows null values when there is no organization**

Null on both sides of an MCP tools change is the expected result whenever the enclosing `claude_user_settings_updated` activity has a null `organization_id`. In that case Anthropic's Compliance API (`GET /v1/compliance/activities`) shows that the user altered the setting and never returns what it was or what it became. Where values do appear, `current_value` and `previous_value` take the form of maps of booleans instead of a single boolean. The `updates` entry with this behavior is the `McpToolsEnabled` object, whose type is `mcp_tools_enabled`.